**Which verdict field do I use to return a sanitized version of the prompt?**

There isn't one. Inference hooks, the Claude Enterprise feature that routes governed requests to your AI security server, support exactly two verdicts: allow and deny. Rewriting a prompt isn't supported, and neither is redacting part of it.

An allow, `{"action": "allow"}`, lets the request proceed. A deny rejects the request, and the user sees a blocked-by-policy message that starts with the reason your server put in `deny_reason`. To continue after a deny, the user removes the denied content from what the app sends next.